A data engineer at a retail chain keeps calling the address for a single team and wonders why he wrote a second function for its roster that points to the same URL. One of the two paths must be incomplete.

The Claude Compliance API treats these as separate endpoints. Get Compliance Group is `GET /v1/compliance/groups/{group_id}`, while List Compliance Group Members adds one more segment and is `GET /v1/compliance/groups/{group_id}/members`. His roster function was missing the `/members` suffix. The corrected version reads:

```python
def members_path(group_id):
    return f"/v1/compliance/groups/{group_id}/members"
```

Both endpoints use the GET method and both identify the group through `group_id` in the path. The trailing `members` segment is what makes the request a listing of the members of that group.